**Where's a detailed walkthrough of similarity-based example retrieval for classification with Claude, and what accuracy result goes with it?**

Anthropic's classification recipe covers it: https://platform.claude.com/cookbook/capabilities-classification-guide. The technique uses a vector database to run similarity searches over a dataset of examples and retrieve the most relevant ones for a given query. It has been shown to raise accuracy from 71 percent to 93 percent.

For support ticket routing on the Claude API, the approach fits when requests are highly variable and a single prompt can't hold enough examples to represent them. The recipe also offers more example code and detailed evaluation guidance. To see what retrieval does for your own queue, measure accuracy on your test cases and compare it with the thresholds you set.